`app.sendMessage` can return a result with no error before the user has agreed to the message that an MCP App sent to Claude. That result says nothing about whether the user allows or declines the message. The view, one rendered instance of the app's UI in Claude, shouldn't take it as evidence that Claude read the message. A neutral status such as "Continue in the conversation." suits this outcome.